**Pair programming, with one slow test run**

Developers chat with an editor plug-in almost continuously, except when they run the full test suite. That happens before roughly 1 or 2 messages in 20 and takes ten to twenty minutes, after which the next reply is noticeably more expensive.

The Claude API's prompt cache lasts 5 minutes by default, so these breaks let it expire. On Claude Opus 5.5 or Claude Sonnet 5.5, when just 1 or 2 gaps in 20 fall between 5 minutes and an hour and none exceeds about half an hour, keep the 5-minute cache warm instead of buying the 1-hour duration. That means keep-alive requests: the previous request re-sent every 4 minutes to refresh the cache.

At default effort, Anthropic measured savings against the 1-hour duration of 8% to 13% on Opus 5.5 and 8% to 16% on Sonnet 5.5. Those tests sent their keep-alive requests with `max_tokens: 1`.